**Getting into a Console account: Google credentials or an emailed link**

Someone who wants to reach their Claude Console account can either use an existing Google account or have a login link sent to their inbox. The first route is the "Continue with Google" button, and the second is the "Continue with email" button. Both choices appear when you navigate to the Claude Console. Neither route involves a dedicated Console password, which can't be created at this time.